**Where new parts go when a single-command plugin grows**

When a one-command Claude Code plugin needs event handling, the author creates `hooks/hooks.json`. If it needs agents, their definitions go in a new `agents/` directory. A second or third command is another `.md` file inside `commands/`, and details such as version, description and author are written into the manifest file `plugin.json`. This guidance is listed under "Extending This Plugin" in the anthropics/claude-plugins-official repository, in the plugin-structure skill's example `minimal-plugin.md`.